**What does the auto mode classifier in Claude Code actually get to see? And what looks at tool output?**

The classifier is the model that reviews actions instead of you in auto mode. In Claude Code's own classifier requests, its inputs include your user messages, your CLAUDE.md content, and tool calls. Some read-only lookups, such as file reads, are left out of the tool calls it sees.

Tool output has another layer. A separate server-side probe scans incoming tool results and flags suspicious content before Claude reads it. The probe examines what comes back from tools, while the classifier judges whether a pending action should run.